# The List API Keys endpoint of the Claude API

An organization that uses the Claude API can retrieve its API keys with the List API Keys endpoint, which belongs to the beta organization part of the API. The method is `GET`, the path is `/v1/organizations/api_keys`, and the full URL is `https://api.anthropic.com/v1/organizations/api_keys`. Results come back one page at a time.

A minimal request in curl passes the caller's key as a bearer token:

```bash
curl https://api.anthropic.com/v1/organizations/api_keys \
    -H 'anthropic-version: 2026-10-21' \
    -H "Authorization: Bearer $ANTHROPIC_API_KEY"
```

The `anthropic-version` header appears here with the value `2026-10-21`, but this endpoint treats the header as optional.

No query parameter is required either. Eight are available, and they fall into two groups. Three control paging: `after_id`, `before_id` and `limit`. Five narrow the results: `created_by_user_id`, `key_types[]`, `principal_ids[]`, `status` and `workspace_id`.

The response body has four top-level fields:

- `data` is an array of `BetaAPIKey` objects, one for each key on the page.
- `first_id` is the first ID in `data`, as a string or null.
- `last_id` is the last ID in `data`, as a string or null.
- `has_more` is a boolean that says whether further results exist in the direction that the request was paging.

Because `first_id` and `last_id` can be null, client code should check them before using them. A request with no filters also does not return every kind of key: Admin API keys are listed only when the request asks for them through `key_types[]`.